After a long research session by his Claude Managed Agents agent, a freelance data analyst has several questions. What did the session cost? How do the numbers break down for each of the agent's tools? What was each thread doing? He would also like to read the underlying events for himself.

The Inspector panel in the Console session viewer covers all four. As described in Anthropic's Claude changelog on August 19, 2026, the panel shows cost, raw events, per-tool statistics, and per-thread activity. Cost answers his first question, per-tool statistics his second, and per-thread activity his third, while raw events give him the record that he wants to read directly.

The Inspector panel is one of three parts of the session viewer. The other two are a timeline minimap and a transcript grouped by model request.